Leah runs a coaching business and has hired a freelancer to build a tool that pulls the written recap of each client call from Zoom into her notes, and removes a recap once she no longer wants it. The freelancer needs the right OAuth scopes, which are the permission strings a Zoom app is granted. According to the granular scopes reference in the partner-built Zoom plugin of anthropics/knowledge-work-plugins, two endpoints cover this. "Get a meeting or webinar summary" accepts `meeting:read:summary`, `meeting:read:summary:admin` or `meeting:read:summary:master`. "Delete a meeting or webinar summary" accepts `meeting:delete:summary`, `meeting:delete:summary:admin` or `meeting:delete:summary:master`. Reading and deleting are separate actions with separate scopes, so the tool needs one scope from each group. Both endpoints handle webinar summaries too, even though the names begin with `meeting`.